**Where `error.details.error_code` shows up in seven SDKs**

`error.details.error_code` is a field in the response body of a refused Admin API request for customer-owned storage under Enterprise Frontier Safeguards (EFS, in beta). One example value is `organization_not_eligible`. In Anthropic's Python, TypeScript, C#, Go, Java, PHP and Ruby SDKs, a refused request makes the call fail with an error whose text contains the complete response body, so the field can be read there. Rust is the exception and uses the `error_code()` method on the API error.